Setting `thinking.display: "summarized"` opts a request back into thinking summarization, which matters on Claude Opus 4.7 and Claude Opus 4.8 when a product surfaces reasoning to its users. Prompts deserve attention in the same upgrade, since subagent, instruction-following, tool-triggering and length-control prompts might work differently on the new model. Running `/claude-api migrate` from the `claude-api` Agent Skill addresses both needs: it handles that silent default and flags those prompts.